`ctx` comes first and `err` comes back second in both `client.Beta.Agents.New` and `client.Beta.Sessions.New`, the Go SDK calls that create Claude Managed Agents agents and sessions. Each returns the new object together with the error value. Test `err` before touching fields like `agent.ID` or `session.ID`.

```go
ctx := context.Background()
agent, err := client.Beta.Agents.New(ctx, anthropic.BetaAgentNewParams{
    Name:  "Build Helper",
    Model: anthropic.BetaManagedAgentsModelConfigParams{ID: "claude-opus-5-6"},
})
if err != nil {
    panic(err)
}
fmt.Println(agent.ID)
```